Claude Sonnet 5.6 comes with its own Anthropic prompting guide, "Prompting Claude Sonnet 5.6," which addresses nine topics: effort, reducing thinking, unrequested changes, research and long agent tasks, computer use, progress updates and reports, system prompt rules, formatting instructions, and safeguard refusals. Developers who build on Claude Sonnet 5.6 are advised to read it before they apply the general prompting techniques.